**Q: The Discover phase in openshell-policy, where agents ask for network rules, is staging only, isn't it? What are the steps?**

Yes. The openshell-policy quickstart in anthropics/claude-quickstarts says to do it in staging, on tasks you chose, with nothing in reach that you would mind the agent touching.

Set `profiles.<name>.proposals: true` and start all three services: dispatcher, reviewer and audit collector. Run the agent on real tasks, and each rule it asks for is decided at once. Then run `agentpolicy promote --profile <name>`, which prints the grants that sessions were given and used as a diff of `policy.yaml`. Follow with `agentpolicy shrink --profile <name>`, which prints the starting grants no session used in the window. Repeat until promote has nothing to add.